`BetaFallbackState` holds per-conversation state for `BetaRefusalFallbackHandler`, the client handler in the Anthropic C# SDK (namespace `Anthropic.Helpers`) that provides refusal fallbacks on platforms other than the Claude API and Claude Models on Google Cloud (Anthropic managed). An instance comes from `BetaFallbackState.Create()`. Calling `Use()` on it in a `using` statement scopes the state around the calls in that block.

```csharp
var fallbackState = BetaFallbackState.Create();
using (fallbackState.Use())
{
    // calls for this conversation
}
```